A procurement analyst at a mid-sized retailer has been asked to find out whether companies like hers already use Claude, and what they do with it. She does not want to read about every organization; she wants the ones closest to her own.

Anthropic's customer stories page at claude.com/customers is the place to look. It collects stories of organizations putting Claude to work, and it lets readers filter them four ways: by industry, by product, by company size or by region. She can narrow the list to her industry, then to companies of a similar size, and read only what remains. Among the listed stories are Pictet turning "weeks of work into hours with Claude Code" and Advantage Solutions giving frontline managers 70,000 hours back with Claude.